Priya is building a support chat widget in TypeScript. Her users type whenever they like and close the window whenever they like, and she needs those events to reach one long-running Claude conversation.

The Agent SDK's streaming input fits here: it keeps a session open so the application can send more than one message while it runs. In TypeScript, the messages come from an async generator passed as the `prompt` of `query()`, and a small queue connects her interface to that generator. She writes three functions:

* `pushMessage()`, which the input handler calls for every message the user sends.
* `closeInput()`, which the handler calls once the user closes the chat.
* `userMessages()`, the async generator itself, used as `query({ prompt: userMessages() })`.

`pushMessage()` appends to an array that the generator reads from. With the array empty, the generator waits until a message arrives or the chat closes.